# How to make a marketplace slash command configurable

These steps follow the marketplace guide in the command-development skill of the plugin-dev plugin, part of anthropics/claude-plugins-official. They apply to Claude Code slash commands that are distributed to other users.

**1. Declare the defaults.** The guide's configurable-command template lists its default settings first: `verbose: false`, `color: true` and `max_results: 10`.

**2. Look for a user config file.** The template checks `.claude/plugin-name.local.md`, a Markdown file whose YAML frontmatter (the block between `---` lines) holds the user's settings.

**3. Read each setting, or fall back.** An `if [ -f ... ]` test guards the read. For each setting, `grep` finds the line, `cut` takes the second colon-separated field and `tr` removes spaces. This excerpt shows one of the three settings:

```bash
if [ -f ".claude/plugin-name.local.md" ]; then
  VERBOSE=$(grep "^verbose:" .claude/plugin-name.local.md | cut -d: -f2 | tr -d ' ')
  echo "✓ Using user configuration"
else
  echo "Using default configuration"
  echo "Create .claude/plugin-name.local.md to customize"
fi
```

When the file is absent, the command runs on its defaults and tells the user which file to create.

**4. Write sensible defaults with shell default expansion.** A second template, for smart defaults, uses `${FORMAT:-json}`, `${OUTPUT:-stdout}` and `${VERBOSE:-false}`, which default to json, stdout and false.

**5. Show both ways to override.** In that template, users can pass arguments:

```
/command --format yaml --output file.txt --verbose
```

They can instead set values in the frontmatter of `.claude/plugin-name.local.md`:

```yaml
---
format: yaml
output: custom.txt
verbose: true
---
```